**Q: I'm building a per-session container image for Claude Managed Agents, and I'd like to write my own worker process inside it. The host only polls, starts the container, and grabs the next item. What's my worker on the hook for?**

Posting the stop signal. When a work poller loop launches a sandbox for a work item and moves on, you set the poller's `auto_stop` option to false (Python: `False`; TypeScript: `autoStop` to `false`; Go: `AutoStop` to `param.NewOpt(false)`). Left at its default of true, the poller posts a stop once the loop body finishes with the item.

With it off, the worker in the sandbox must post the stop when the session's work ends. Both `ant beta:worker run` and `EnvironmentWorker`'s `handle_item()` (TypeScript: `handleItem()`; Go: `HandleItem()`) already do that. Managed Agents is in beta.